`forceLoginOrgUUID`, the Claude Code managed setting that restricts login to a given Claude Enterprise organization, also changes what a leftover Claude Console credential does. Without the setting, an old credential quietly overrides the new login and usage keeps billing to the Console organization. Once the setting is deployed, Claude Code refuses to start and tells the user that the leftover credential has to be removed, whether it is `ANTHROPIC_API_KEY`, `ANTHROPIC_AUTH_TOKEN` or `apiKeyHelper`.